A system prompt that had been served from Claude's prompt cache can suddenly need re-caching in the middle of a long conversation. One cause is a newly generated summary: it requires its own cache write, and without additional cache breakpoints the system prompt's cache is invalidated along the way. Such summaries come from threshold compaction, the Messages API feature that condenses earlier context at a set token count, enabled with the `compact_20260112` edit and the `compact-2026-01-12` beta header.